A public observatory wants one Python call that takes a visitor's request, lets Claude check the viewing calendar, and hands back the answer to print. The developer has a function ready but is unsure where the automatic loop lives and what it returns.

That loop is the tool runner in the Claude Python SDK. It sits under `client.beta.messages`, not `client.messages`. Chaining `.until_done()` runs it to completion and returns the final message. The answer is in the `content` blocks whose `type` is `"text"`.

```python
final_message = client.beta.messages.tool_runner(
    model="claude-opus-5-6",
    max_tokens=1024,
    tools=[list_calendar_events],
    messages=[{"role": "user", "content": "What is on March 30, 2026?"}],
).until_done()

for block in final_message.content:
    if block.type == "text":
        print(block.text)
```

Here `client` is `anthropic.Anthropic()`, and `list_calendar_events` is a function decorated with `@beta_tool`, which makes it a runnable tool.